**Q: I saw something called Chamelio in the Claude marketplace. What is it, and who is it for?**

Chamelio describes itself as "an AI-native intelligence platform for in-house legal teams," so its intended users are the legal departments inside companies. Its entry on the Claude marketplace offers a connector, meaning an integration that gives Claude a set of tools for working with Chamelio. The listing sums up the connector's purpose in three parts: searching contracts, tracking and starting legal workflows, and asking Chamelio's AI legal agent. That agent belongs to Chamelio, and Claude hands questions to it through the connector. A Chamelio admin must turn on Chamelio's MCP feature before the connector can be used.